**Q: I'm just starting out with Claude Managed Agents in Terraform. Is there a way to give a deployment a goal and a grading standard, beyond sending it a plain message?**

Use a `user_define_outcome` event in the `initial_events` list of the `anthropic_beta_deployment` resource. It has three attributes, all optional. The `description` string says what the agent should produce and serves as the task specification. The `rubric` says how to grade the outcome, given as text or as a file reference. The `max_iterations` number sets how many eval→revision cycles run before giving up, with a default of 3 and a maximum of 20.

```terraform
initial_events = [
  {
    user_define_outcome = {
      description    = "Compile yesterday's orders into report.md."
      max_iterations = 5
      rubric         = { text = { content = "The report lists every order." } }
    }
  },
]
```